Dolores manages the front desk of a small veterinary clinic. After closing time, an answering service takes the clinic's calls. She already uses Claude during the workday and wonders whether she can deal with the answering service from there too.

The Claude marketplace lists a plugin for this purpose called Kauneonga. It is made by Kauneonga LLC and carries the "Anthropic verified" label. Its listing opens with the words "Work with your answering service from Claude," which matches what Dolores wants to do.

Before bringing the idea to the clinic's owner, she notes three details: the plugin's name is Kauneonga, its maker is Kauneonga LLC, and it is marked as Anthropic verified. The listing is at https://claude.com/marketplace/plugins/kauneonga.